Session creation is the step where an unreachable MCP server shows up in Claude Managed Agents (beta). Take an agent that declares a server at `tools.example.com` and a `limited` environment that neither lists this host nor enables MCP access. The following Python SDK call then fails with a 400 error:

```python
session = client.beta.sessions.create(
    agent=agent.id,
    environment_id=environment.id,
)
```

Two remedies exist in the environment's `networking` config: add `tools.example.com` to `allowed_hosts`, or change `allow_mcp_servers` from its default of `false` to `true`.